A real estate agent named Lucia has a block of text from her previous AI assistant listing what it knew about her listings and writing style. She is looking through Claude for the proper place to put it.

That place is Claude's memory import flow. In the new memory experience, Lucia goes to Settings > Your Claude and selects "Import." If her account shows the older Settings layout, the path is Settings > Memory, followed by "Import."

The screen that opens contains two things: the recommended export prompt, which is meant to be run in the other AI service to collect stored memories, and a text box where the results are pasted. Someone who hasn't exported yet can take the prompt from there. Imports are experimental and run on the web and Claude Desktop on Free, Pro, Max, Ultra, Team, and Enterprise plans, except Enterprise organizations on legacy memory.